When a `summary` object or a readiness flag from a QuickBooks tool disagrees with the rows, the rows win. Skills in Anthropic's Small Business plugin are told to add the rows up themselves and to believe whichever call actually returned rows, instead of relying on the tool's convenience answer. This idea is the stated theme of `quickbooks-report-traps.md`, the plugin's shared list of QuickBooks gotchas.